The outreach-composer skill in Anthropic's small-business plugin tells Claude how to handle an owner's correction to a draft. Applying the edit to that one draft and moving on is marked as the bad response. The good response has three parts: apply the edit, write it into the shared voice profile (the record used to make drafts sound like the owner), and tell the owner this was done. The sample wording is: "Cut it, and noted it in your voice profile so it won't come back."